**Q: How do we know which requests EFS can cover when our customer both uses Claude in-house and offers it to their own users?**

The customer has to tell you. When a platform's customer serves Claude to their own customers, the Enterprise Frontier Safeguards (EFS) onboarding steps on Claude Platform can give EFS only to that customer's internal use. If they're eligible and want EFS, have them identify which requests are internal.

Say a software company has staff using Claude and also ships a Claude-powered feature to its clients. Onboarding can cover the staff requests only. The client requests go through the workspace without EFS. If the company wants EFS for its clients as well, contact your Anthropic account team to ask about it.